The prompt behind a conference-registration backend spends two sentences on what went wrong and twenty lines on braces, key names and nesting. Its author would like the prompt to talk only about the event.

Structured outputs on Claude Platform separate those two jobs. The user message carries the content, and a JSON schema sent with the request fixes the format of Claude's answer. In the Python SDK, the schema is a Pydantic class given to `client.messages.parse` as `output_format`:

```python
from pydantic import BaseModel

client = Anthropic()


class APIResponse(BaseModel):
    status: str
    request_id: str


response = client.messages.parse(
    model="claude-opus-5-6",
    max_tokens=1024,
    output_format=APIResponse,
    messages=[
        {
            "role": "user",
            "content": "Write an API response: request req_2abc3def has an invalid email.",
        }
    ],
)
```

The message names the request and its problem in one sentence and lists no fields. The `status` and `request_id` keys come from `APIResponse`.